# Worked example: recovering a Terraform setup, with a CloudFormation comparison

An engineer is creating an Amazon S3 bucket for customer-owned storage under Enterprise Frontier Safeguards (EFS, in beta), using the Terraform commands from the Claude Console's **Connect storage** dialog.

Her first apply fails: the bucket name she entered already exists in somebody else's AWS account. Terraform made no resources, and a second attempt would not help. She deletes the storage destination, connects a new one with a different bucket name, and takes the commands that the dialog now gives for it.

The first apply for the new destination stops partway. A partial failure is handled differently, so she repeats the identical apply and it fills in the missing resources. Had an apply instead found the bucket in her own AWS account, left from an earlier apply, she would have kept the name and either restored the folder's state or run `terraform import`.

A colleague follows the CloudFormation route and renames the stack in the command. His deploy stops right away with an `Fn::Select` error, which signals that the stack name and `RoleDigest` disagree. Nothing was modified, so he runs the dialog's command unaltered. If he had been updating an existing stack under another name, the right move would have been to leave it untouched and contact the Anthropic account team.

His next failure has a different cause. He checks the stack's **Events** tab, and he could equally have run the two read-only commands shown under the deploy command in **Create in AWS**. Still unsure, he sends all of the output to the account team. He doesn't add `--debug`, since that output can expose his AWS session token.